Up to 100 characters are available for labeling who answers member questions about access, seats, and managed features in a Claude Team or Enterprise organization. The label can identify an individual or a team, for example "IT Help Desk," and supplying it is not required. A Primary Owner or Owner enters it in the Name (optional) field when setting the internal help contact.